**Data retention exemption for Covered Models: who can apply, and which platforms does it reach?**

The application is for organizations that already have a legacy zero data retention (Legacy ZDR) arrangement with Anthropic. Covered Models, such as Claude Opus 5.6 and the 5.2, 5.1, and 5 versions of Claude Fable and Claude Mythos, require 30-day data retention unless an organization qualifies to use them with zero data retention. An organization applies for a data retention exemption in order to use supported Covered Models under Legacy ZDR for internal use.

The application covers three platforms: the Claude API, Claude Platform on AWS, and Claude Models on Google Cloud (Anthropic managed). Keep both limits in mind, since it extends to supported Covered Models and to internal use.